A garden center's help kiosk has a small screen with room for the recommendation only. The developer wants Claude to reason about soil and sunlight first, and wonders whether hiding that reasoning will also save money.

This is a matter of thinking configuration on the Claude API. Thinking is the reasoning that Claude does before it answers, and it is configured with the `thinking` field. The configuration has defaults for how the thinking is displayed, and certain limits apply to requests that use thinking. The developer should check both for the kiosk's model before launch.

Hiding the text won't reduce the cost. The bill is the same for every `display` value, since thinking tokens are billed as output whether or not the response shows them. A lower effort level makes Claude think less often and for less time, though hard tasks can lose quality.